Snowflakes are Discord's numeric IDs, and they are the IDs used by the Claude Code Discord plugin. A user obtains one by enabling Developer Mode, right-clicking and choosing Copy ID. Guild channels are opt-in, one channel ID at a time. Further detail is in the plugin's ACCESS.md, which covers groups and multi-user setups, DM policies, guild channels, mention detection, delivery config, skill commands and the `access.json` schema.